# The inviolable line: where numbers come from in the fraud-detection skill

Anthropic's fraud-detection skill, published in the anthropics/healthcare repository, divides its work between deterministic code and a model. The deterministic part, which the skill calls the "floor", does the detection. The model judges and narrates on top of it. The skill names the boundary between the two "the inviolable line": the model adjudicates, explores and narrates freely, but "any dollar or rule allegation must trace to a detect-stage deterministic recompute", which is performed by the gate in `scripts/gate.js`.

The floor begins with a sweep invoked as `scripts/screen.js <corpus.duckdb> <quarter> <lob>`, taking the claims database, the rule quarter and the line of business. It runs every detector and makes zero model calls. Each detector is a single deterministic module named `scripts/dNN-*.js`, and all of them share the Finding shape. `scripts/pipeline.js` carries their output through the sequence run → gate → roll up → rank → `referrals.json`, so gating happens before findings are rolled up and ranked.

At the gate, every cited number is recomputed independently. A finding that carries no citation, or whose number does not reproduce, is dropped. The skill calls this rule "citation-or-zero": an allegation cites a public rule with a value the gate can recompute, or it does not survive.

The two model-driven stages that follow have narrower powers. Adjudicate can dismiss or downgrade a finding, provided it records an auditable reason, but it never adds a finding and never alters a finding's dollars. Synthesize writes narratives that are kept separate and clearly marked as model output, and those narratives never bring in a number that the floor did not compute.